Bubble is a no-code AI app development platform, meaning that people use it to build applications without writing code. Anthropic's Claude customer case study lists Bubble as a startup in the software industry, located in North America. The case study put the platform at more than six million users, who had built more than seven million web and native mobile apps.